A developer at a translation agency has built a subtitle workflow on Claude Platform. She has already created a key in Azure Key Vault and wants Claude's stored data encrypted with it, but she isn't sure how to get the capability enabled for her organization, or whether every customer has to do this.

What she wants is customer-managed encryption keys (CMEK), the feature where Anthropic uses a customer-held key from AWS KMS, Google Cloud KMS, or Azure Key Vault to encrypt certain data at rest. CMEK is optional, so the agency is free to go without it. If the agency wants it and is an eligible organization, the way to turn it on is to contact its Anthropic account team. The setup itself then needs a person with the right role, which on Claude Platform is Organization Admin.